A finished scan by Anthropic's directory leaves a plugin version in one of three states:

* **Passes every check:** the version can be published.
* **Held for a reviewer:** an Anthropic reviewer reads the version, and it can go live only after the reviewer clears it.
* **Doesn't pass:** the developer portal (claude.ai/directory/manage) lists the rules that the version breaks.